**Users can edit their earlier messages in our app. Is that a problem during async compaction?**

*The edit button rewrites the stored message in place. We're adding background summaries with the Claude API.*

It is a problem for as long as a compaction request is in flight. Background compaction (beta, header `compact-2026-09-04`, select models) sends your history off to be summarized while the conversation continues, and during that window the history is append-only. New turns go at the end, and nothing already in the history may be edited. The rule covers the whole history, not only the messages that the request carried.

Have your app track whether a request is pending and block in-place edits during that time. The request stops being pending once its summary block is swapped in or the request has failed.